**Questions and answers: the people behind an OFL font**

The SIL Open Font License (OFL) Version 1.1 is reproduced in the THIRD_PARTY_NOTICES.md file of Anthropic's anthropics/skills repository. Several of its clauses concern the people who make and hold copyright in the "Font Software", meaning the files released under the license.

*Whom is the license meant to serve?*
According to its preamble, the OFL supports the font creation efforts of academic and linguistic communities. It also seeks to stimulate worldwide development of collaborative font projects and to offer a free and open framework for sharing and improving fonts in partnership with others.

*Who counts as an Author?*
The term reaches beyond type designers. The license defines an Author as "any designer, engineer, programmer, technical writer or other person who contributed to the Font Software."

*Can their names appear in marketing for a derivative font?*
Condition 4 says no, with two exceptions. The names of the Copyright Holder(s) or the Author(s) shall not be used to promote, endorse or advertise any Modified Version, which is the license's term for a derivative. They may be used to acknowledge those parties' contributions, or with their explicit written permission.

*Does the Copyright Holder promise anything about the fonts?*
No. The Font Software comes "AS IS", with no express or implied warranty of any kind. That exclusion takes in merchantability, fitness for a particular purpose, and noninfringement of copyright, patent, trademark or other right.

*Is the Copyright Holder answerable if something goes wrong?*
The disclaimer states that the Copyright Holder is not liable for any claim, damages or other liability that arises from using the Font Software, from being unable to use it, or from other dealings in it.